Suppose a Python coding assistant on `claude-opus-5-6` should have long conversations summarized automatically while its system prompt stays in the prompt cache. The system prompt goes in as a text block marked ephemeral, and threshold compaction (beta) is switched on through an edit. Both settings are arguments to the Anthropic Python SDK method `client.beta.messages.create`.

```python
import anthropic

client = anthropic.Anthropic()
messages = [{"role": "user", "content": "Help me build a website"}]
system = [{"type": "text",
           "text": "You are a helpful coding assistant...",
           "cache_control": {"type": "ephemeral"}}]

response = client.beta.messages.create(
    betas=["compact-2026-01-12"],
    model="claude-opus-5-6",
    max_tokens=16000,
    system=system,
    messages=messages,
    context_management={"edits": [{"type": "compact_20260112"}]},
)
```